Many sessions can run against a single agent in Claude Managed Agents (beta), because an agent keeps existing after it is made. A Java application therefore saves one value, the agent ID, and supplies it every time it starts a session with `client.beta().sessions().create`. That ID originates from a one-time call in the Anthropic Java SDK, `client.beta().agents().create`, which need not be repeated for later sessions.